**Worked Example: Checking a $59 Price Target**

The Task 3 valuation workflow of the initiating-coverage skill (anthropics/financial-services) includes an illustrative company trading at $42.00. Its summary table can be read against the skill's overall quality checks:

```
Method                  Low     Base    High    Weight  Weighted Value
DCF Analysis            $42     $46     $51     50%     $23.00
Trading Comps (NTM)     $64     $71     $78     40%     $28.40
Precedent Trans.        $70     $79     $88     10%     $7.90
```

DCF stands for discounted cash flow, and comps are comparable companies. The checks require at least two methods, DCF plus comps at minimum, and this example uses three. They require a low/base/high range rather than just a point estimate, which each row supplies. Weighting must be explained and appropriate; the example cites high confidence in projections, a robust peer set and unlikely near-term M&A. Bull, Base and Bear scenarios, sanity checks, and documented rationale for all assumptions are also required.

The weighted values sum to $59.30, rounded to a $59.00 target. The implied returns check asks what internal rate of return runs from the current price to the target over 12 months and whether it fits the rating. Here the example shows +40.5% upside beside a BUY / OUTPERFORM rating.

Two more questions apply. What growth is the market pricing in at $42.00, and is it reasonable given the company's trajectory? Does the total market cap make sense given company size and peers?

To meet Task 3's success criteria, the finished work needs a defensible target, a clear buy/hold/sell call, 3-5 catalysts and 3-5 risks, in auditable and transparent form.